# Reference Notes: Library Link and Error Codes in the Zoom Video SDK for Linux

The Zoom Video SDK for Linux is a C++ library, shipped as `libvideosdk.so`, that lets an app join video sessions. The notes below come from the Video SDK Linux guide in the partner-built Zoom plugin in anthropics/knowledge-work-plugins.

## Before the app runs

The guide lists a versioned symlink for the SDK library as required runtime setup. It is made inside `lib/zoom_video_sdk`:

```bash
ln -sf libvideosdk.so libvideosdk.so.1
```

## Reading a result code

A code of 0 is named Success and means that the operation succeeded. The other codes in the guide's table fall into two groups by number.

Four codes in the 1000s concern authentication:

- **1001, Auth_Error:** Authentication failed.
- **1002, Auth_Empty_Token:** No token was provided.
- **1003, Auth_Wrong_Token:** The token is invalid.
- **1004, Auth_Expired_Token:** The token has expired.

Three codes in the 3000s concern the session:

- **3001, Session_Join_Failed:** The app failed to join.
- **3008, Session_Need_Password:** A password is required.
- **3009, Session_Password_Wrong:** The password is wrong.

The specific codes separate a missing credential from a bad one. For tokens, 1002 marks an absent token and 1003 marks an invalid one, with 1004 kept for expiry. For passwords, 3008 reports that the session needs one and 3009 reports that the one supplied is wrong. The remaining two, 1001 and 3001, name only the stage that failed.